**New to this package. In what order should my `catch` clauses go so that bad credentials, App Attest problems and random API failures are all covered?**

In Claude for Foundation Models (beta Swift package, OS 27 betas), an authentication failure surfaces as `ClaudeError.missingCredential`, or as `ClaudeError.attestationFailed` when you authenticate with App Attest. Go from specific to general:

```swift
do {
  let response = try await session.respond(to: prompt)
  print(response.content)
} catch ClaudeError.missingCredential {
  // Prompt for a Developer API key.
} catch let error as LanguageModelError {
  // Rate limits, timeouts, and other framework-shaped errors.
} catch {
  print(error.localizedDescription)
}
```

The last clause receives other `ClaudeError` cases, transport errors and the remaining API errors, such as an invalid request or a permission error. Those API errors have a type the package doesn't make public, so `localizedDescription` is how you read the API's message.